**Is the PowerShell tool on? Claude Code on Windows with Git Bash**

With Git Bash present on Windows, whether Claude Code offers its PowerShell tool depends on how the session connects. Sessions on Amazon Bedrock, Google Cloud's Agent Platform, or Microsoft Foundry get the tool by opting in with a value of `1`. People signed in with a claude.ai or Console account have it by default and can opt out with `0`. Both values go in the environment variable `CLAUDE_CODE_USE_POWERSHELL_TOOL`. For a Bedrock, Agent Platform, or Foundry session started from Windows CMD:

```batch
set CLAUDE_CODE_USE_POWERSHELL_TOOL=1
claude
```